Zofia, a platform engineer at an insurance broker, runs a Claude apps gateway for her organization. A colleague sends her a plugin catalog entry in which one plugin is mandatory and the others are optional, and asks her to paste it into the gateway's configuration.

The entry contains `"installationPreference": "by_plugin"`, the setting that gives each plugin of a plugin marketplace its own level in Claude Desktop on 3P, version 20.3155.0 or later. A Claude apps gateway doesn't start with `"by_plugin"` in its configuration, so Zofia must not use the value there.

The other values of `installationPreference` apply to a whole marketplace. With `"available"`, the default, users install the plugins that they want. With `"auto_install"`, every plugin installs automatically and stays uninstalled if a user removes it. With `"required"`, every plugin installs automatically and users can't uninstall or disable it.